**Q: I'm new to this. I know my team talked about a subject somewhere in Slack, but I can't remember which channel. Can the Slack plugin for Claude Code track it down?**

That is the job of the `/slack:find-discussions` command. In the Slack plugin for Claude Code, kept under `partner-built/slack` in Anthropic's knowledge-work-plugins repository, it finds discussions about a specific topic across Slack channels:

```
/slack:find-discussions <topic>
```

Replace `<topic>` with the subject you are looking for. The argument is a topic rather than a channel name, so you can run it without remembering where the conversation happened. The plugin's channel-based commands, `/slack:summarize-channel` and `/slack:channel-digest`, work the other way: you name the channels, and they report recent activity there.